A legal operations manager learns that his department has changed the point at which issues get escalated. He wants the team's assistant to reflect that without sitting through the whole setup again.

In the corporate-legal plugin of Anthropic's claude-for-legal repository, such positions live in the practice profile, a config file written by the cold-start-interview skill. The skill's closing note gives three ways to change it:

1. Say it in conversation, for example "update my playbook to prefer X" or "change my escalation threshold to Y", and the relevant skill will write the change.
2. Re-interview one part:

```
/corporate-legal:cold-start-interview --redo <section>
```

3. Edit the config file directly. It is plain text, at `~/.claude/plugins/config/claude-for-legal/corporate-legal/CLAUDE.md`.

For a single threshold, he can state the new value in one sentence and the relevant skill records it.